**A second look at an AWS trust policy**

Wanjiru, who manages IAM for an agricultural co-op, has written the trust policy for the role that Claude will use from Slack. She has been comparing it by eye with example token values and wants something more dependable that won't disturb the existing connection.

Claude Tag's Federated agent access, which lets Claude authenticate with short-lived signed identity tokens, has a tool for AWS role connections. In the console's **Cloud roles** table, she finds the role's row, chooses **Check trust policy**, and pastes the policy. It's checked against that connection's token format. The check runs in her browser and doesn't change the connection.

It examines the pasted policy only. AWS roles have no connection check like the one offered for gateways, and Anthropic doesn't review trust policies, so Wanjiru verifies the rest with the steps on the AWS role setup page.